A dashboard that keeps up with changing data and an animated explainer made of editable code were the two capabilities Anthropic put into beta on October 8, 2026. The Claude changelog filed the announcement under Artifacts and gave each capability its own product name: the dashboards come from Claude Dashboards, and the animations come from Claude Motion.